# Launch checklist for a Claude Code channel under development

Use this list when starting an interactive Claude Code session with a custom channel, meaning an MCP server of your own that pushes events to Claude. During the research preview such a channel is off the approved allowlist and loads through `--dangerously-load-development-channels`.

**Before launch**

- Choose the entry form. A bare `.mcp.json` server with no plugin wrapper is written `server:<name>`, as in `claude --dangerously-load-development-channels server:webhook`. A plugin you are developing is written `plugin:yourplugin@yourmarketplace`.
- Put each custom channel on the development flag. The allowlist bypass is per-entry, so anything listed under `--channels` in the same command does not inherit it.

**While the session is starting**

Up to three dialogs come before the session opens, in a fixed sequence:

1. Folder trust, shown when you haven't trusted this folder or one above it. Choose the option that starts with **Yes**.
2. Project server consent, shown on the first start after adding the server to a project-level `.mcp.json`. It reports "New MCP server found in this project: webhook". Choose **Use this MCP server**.
3. The development channels warning. **I am using this for local development** continues, and **Exit** quits.

**If a test `curl` succeeds but no event shows up**

- Check the server with `/mcp`. A status of `failed` usually points to a dependency or import error in your server file.
- Restart with `claude --debug --dangerously-load-development-channels server:webhook`, then find the stderr trace in `~/.claude/debug/<session-id>.txt`.